Rafael manages accounts for a large corrections agency and wants new hires to get Claude for Government accounts automatically. The colleague who runs the identity provider is out until next week.

The Provisioning step of the tenant setup wizard fits this need. If the identity provider supports SCIM, the provisioning protocol this step uses, connecting it makes accounts get created automatically. The step isn't required, but it is highly recommended.

One label may confuse him: the value called the SCIM base URL appears on this step as **Tenant URL**. When his colleague asks for the base URL, that is the one to pass along.

The colleague's absence doesn't block anything. Rafael may advance to the next wizard step while the work on the provider's side is still unfinished.